Shrinking savings and growing variance are the pattern to expect as a team keeps reducing the effort setting of a Claude app to cut cost. The first reduction saves the most, and later ones buy less while making results less steady. At some point the gap between settings is small enough to sit within the eval's noise band. Reaching that point is the stopping rule for effort, one of the levers in an eval-driven cost-reduction search.